A cheat sheet is being drafted at a car-wash subscription startup so that anyone on call can hook a workspace up to the company's cloud bucket, or unhook it, from a terminal. The author is unsure which commands need an extra flag.

These commands use the `ant` CLI against the Admin API for customer-owned storage, part of the Enterprise Frontier Safeguards (EFS) beta, which keeps Sealed Safety Data in a bucket the company owns. On External Storage requests, which act on Anthropic's record of the bucket, the CLI sends `anthropic-beta: efs-2026-10-01` unprompted. Attaching and detaching are workspace requests that set `inference_data_privacy`, and on those the CLI leaves the header out. Both commands on the cheat sheet therefore include:

```bash
--beta efs-2026-10-01
```

They also need an `org:admin` access token in `ANTHROPIC_AUTH_TOKEN`, with `ANTHROPIC_API_KEY` unset.